Half of a client's tax figures arrived in the brief and half didn't. The associate assembling the meeting packet asks whether running the lookup once more would fill the gaps.

Under the estate-and-tax-brief skill of Anthropic's Claude for Financial Advisors plugin, it would not, and the skill tells Claude never to re-dispatch or re-read for that purpose. A read that fills only some fields can return `PARTIAL`, and that return is used as far as it goes. Filled fields go into the brief as returned. Each unfilled field carries a "— pending [system]" marker together with the reason the read gives.

A read stops at `PARTIAL` in only two cases. Either going further would take a write, which no read in this skill makes, or every call it made returned an error, which a second read would only meet again.